**Questions and answers: calendar and thread use cases in the Claude Agent SDK email agent demo**

*Are the Meeting Calendar and Email Thread Visualizer finished features?*
They are example use cases in the UI State and Components Specification, an undated design proposal in anthropics/claude-agent-sdk-demos. No item in its five-phase checklist (Core Infrastructure, Component System, WebSocket Integration, Frontend, Examples) is checked. The Examples phase names only the financial dashboard, package tracker and task board, plus documentation and tutorials.

*What makes up the Meeting Calendar?*
Its UI state, the persistent data behind the views, is `meeting_calendar`, defined in `meeting-calendar.ts` with `{ events: [] }` as the starting value. `calendar-invite-listener.ts` parses invites. A person answers through `accept-meeting.ts`, `decline-meeting.ts` or `propose-new-time.ts`, and views events with `calendar-week-view.tsx`, `upcoming-events-list.tsx` or `event-timeline.tsx`.

*How does the Email Thread Visualizer compare?*
It is smaller, with two components and two actions. The `thread_visualizer` state in `thread-visualizer.ts` begins as `{ threads: [] }`, and `thread-builder-listener.ts` builds the thread relationships. Its views are the D3-based `thread-graph.tsx` and `participant-network.tsx`, and its actions are `archive-thread.ts` and `mute-thread.ts`.

*How would changes reach the browser?*
The WebSocket phase plans UI state update messages and component instance messages, broadcasts of component templates and of UI state templates (the latter on connect), and handlers for component lifecycle and component actions.

*What would display the components?*
The Frontend phase plans a loader for custom components, a subscription system for UI state, a renderer in chat, interactive component actions and a component panel system.